After trying the Sentry triage quickstart for Claude Managed Agents, a cron schedule is in place on Anthropic's platform, and Claude is not supposed to leave it active unless it has asked the user first. That instruction comes from the quickstart's CLAUDE.md. When the setup was only a disposable evaluation, one command clears all of it away: `uv run python teardown.py`.